**Q: I've been asked to get SSO working for our company's Claude account and I've never done this before. What do I need access to before I start?**

Two systems outside Claude. The first is the DNS settings for the domain in your company's email addresses, because proving ownership of that domain means publishing a DNS record. The second is your company's Identity Provider (IdP), the service employees use to log in to third-party applications, for example Okta or Google Workspace. This applies to Claude Team plans, Enterprise plans and Claude Console organizations alike. If you lack permission to manage Claude or the company's DNS settings, your organization's IT Administrator is the person to contact.